Yuki attached a database connection to her schema-analyst role. On her desktop, where each helper session has its own pane, the analyst reaches the database. On her laptop, where she views helpers from a panel inside the main session, it doesn't.

The connection is an MCP server listed in the `mcpServers` field of a subagent definition, and Claude Code's agent teams treat that field by display mode. For a split-pane teammate, Claude Code applies `mcpServers` under the rules for that field, which also cover a session started with `--agent`. An in-process teammate ignores the field and loads MCP servers from the project and user settings.

On the laptop, Yuki either configures the server in her project or user settings or runs the teammate split-pane. Agent teams, in which a lead session coordinates teammates, are experimental and need `CLAUDE_CODE_EXPERIMENTAL_AGENT_TEAMS=1`.